**Design note: keeping Admin API tooling consistent across Go, Java, C# and the CLI**

An internal toolkit wraps the Claude Admin API, which manages an Anthropic organization, for several teams. Operations have the same shape in each language, but parameter construction, paging and some method names differ. Every "list all" wrapper should use auto-paging, where the SDK fetches subsequent pages during iteration.

*Parameters.* Go uses typed structs named like `anthropic.BetaOrganizationUserListParams`, whose `Limit` field takes `anthropic.Int(10)`. Java relies on builders from `com.anthropic.models.beta.organization.*`, as in `UserListParams.builder().limit(10).build()`. C# writes the options inline: `client.Beta.Organization.Users.List(new() { Limit = 10 })`.

*Iteration.* The C# wrapper loops with `await foreach (var u in page.Paginate())`, where `page` is the list result. Java iterates with `for (var user : client.beta().organization().users().list(params).autoPager())`. The Go wrapper ends with an error check after its loop:

```go
users := client.Beta.Organization.Users.ListAutoPaging(ctx, anthropic.BetaOrganizationUserListParams{Limit: anthropic.Int(10)})
for users.Next() {
	user := users.Current() // ...
}
if err := users.Err(); err != nil { /* handle */ }
```

*Method names.* Fetching organization info is `client.Beta.Organization.Get(ctx)` in Go, so a mapping from Python's `client.beta.organization.retrieve()` cannot simply capitalize the name.

*Shell scripts.* In `ant beta:organization:users list --limit 10`, the flag restricts how many results come back, and the same holds for the invite, workspace, workspace-member and API-key lists. Most `ant` list commands work differently: `--limit` sizes the page and `--max-items` sets the cap. Scripts in the toolkit should comment which meaning applies.